Legora's Claude Marketplace listing carries a notice about terms and responsibility. By purchasing, deploying, accessing, or using the product, a customer agrees to comply with the provider's terms of service and the terms of any applicable open source software licenses bundled with the product. The notice also states that providers are responsible for their product descriptions and product content, and that Anthropic does not warrant provider content is accurate, complete, or error-free.